**What does the top level of the keys JSON look like? I expected a plain array and want to grab the current ML-DSA key.**

It is an object. `GET /v1/compliance/transparency_log/keys`, part of the beta Access Transparency transparency log in the Compliance API, returns three fields: `type`, whose value is always `transparency_log_keys`; `origin`, the log's name, which is informational only; and `log_keys`, the array, which always holds at least one key. The array starts with ECDSA keys, and other algorithms come after. Inside each algorithm's group, the first entry is the one signing new checkpoints, and the remainder run newest first. So filter on `algorithm` equal to `ml_dsa_65` and take the first match. There may be none, because that key is listed once it starts signing.